# Questions and answers: subagent output in TypeScript Agent SDK user messages

**Why does a message with `type: "user"` sometimes belong to a subagent?**
A subagent produces user messages of its own, such as the `tool_result` for a tool call that it made. In the TypeScript Agent SDK these are `SDKUserMessage` objects, and they carry an `agent_id` that identifies the subagent. You need Agent SDK v0.3.292 or later to see that field.

**Where is the outcome of an `Agent` tool call?**
Look at `tool_use_result`, the structured output attached to the message with the `tool_result` block. For the `Agent` tool it is an `AgentOutput`. Build your display from that object, and don't parse the `tool_result` text.

**The result is `completed`, but `content` has only a brief note. Where is the report?**
The subagent delivered its report through a `SubagentHandback` tool call, and the note about that hand-back takes the report's place. On Claude Code v2.1.271 or later in auto mode, this is how every subagent that produces a `completed` result reports, with forks as the exception. Claude gets the report in a separate message from the subagent. Without a hand-back, `content` holds the report itself.

**Can I read an MCP server's `structuredContent` from a subagent's tool result?**
No, results from subagents don't carry `structuredContent`. On other results from an MCP tool that returns it, `tool_use_result` is an object with two relevant members: `structuredContent`, holding what the server sent, and `content`, holding the `McpOutput` value.